A retired teacher shares her statements with an advisory firm and is told she will receive a short write-up. She expects it to say whether her money is well spread out and what she is paying in charges.

If the firm uses the prospect-intake skill of Anthropic's Claude for Financial Advisors plugin, that write-up is the Prospect Summary, a plain-English, prospect-facing document with three sections. Accounts in Scope lists the account types or registrations reviewed, without account numbers and without custodian internals beyond what identifies the account type. Holdings Snapshot gives a high-level view of what is held, by account. Total Assets Under Review is the sum across all accounts.

It will not answer her two questions. The skill excludes asset mix or allocation commentary, fees, and performance or return claims, because the summary confirms "here's what we received and understood," nothing more.